Ravi volunteers as IT support for a charity with no device management. He is building a service that gives staff their Claude Desktop settings, and he has started a spreadsheet with one configuration row per person, although nearly every row is identical.

A bootstrap server, the self-hosted HTTPS endpoint that returns configuration as JSON, doesn't require individual profiles. Returning a single default profile to every entitled user is valid. The response should vary by user or group only where per-user credentials, model allowlists or telemetry attribution are needed. Ravi can drop the spreadsheet and return one profile. If one team later needs `claude-opus-5` in `inferenceModels` while the others keep `claude-sonnet-5`, he adds a second profile keyed on that group. The server still authorizes every caller and returns `403` to anyone who isn't entitled.